**How to attach a validation script to a Claude Code subagent**

These steps set up `db-reader`, a Claude Code subagent that runs database queries through Bash, with a `PreToolUse` hook that checks each Bash command and can block it.

1. Declare the hook in the subagent's YAML frontmatter. The matcher selects the Bash tool, and `command` names the script to run.

```yaml
---
name: db-reader
description: Execute read-only database queries. Use when analyzing data or generating reports.
tools: Bash
hooks:
  PreToolUse:
    - matcher: "Bash"
      hooks:
        - type: command
          command: "./scripts/validate-readonly-query.sh"
---
```

2. Create the script. Any location in your project works, provided that the path agrees with the `command` field. With the frontmatter above, the file belongs at `./scripts/validate-readonly-query.sh`.

3. Read the hook input in the script. Claude Code sends it as JSON on stdin, and the Bash command being executed is at `.tool_input.command`. Capture stdin, then pull out that field with `jq`:

```bash
INPUT=$(cat)
COMMAND=$(echo "$INPUT" | jq -er '.tool_input.command // ""') || { echo "Blocked: can't read hook input" >&2; exit 2; }
```

4. Check `COMMAND` against a list of SQL write keywords. On a match, write an error to stderr and exit with code 2. Otherwise exit with code 0.

5. On macOS and Linux, give the script execute permission:

```bash
chmod +x ./scripts/validate-readonly-query.sh
```

On Windows, write the validation script in PowerShell instead, and add `shell: powershell` to the hook entry.

6. Connect with a read-only database user. This hook catches only common SQL write keywords, and other writes get past it.